**Do I need separate schema classes for tools and for structured outputs?**

I assumed the Anthropic Ruby SDK had one way to describe tool arguments and a different one for structured outputs. Do I have to learn two systems?

**Answer:** No, one mechanism covers both. The Ruby SDK calls these definitions input schemas. An input schema is a structured data class that inherits from `Anthropic::BaseModel`, and such classes serve tools as well as structured outputs. You declare the fields inside the class body:

```ruby
class GetWeatherInput < Anthropic::BaseModel
  required :location, String, doc: "The city and state, e.g. San Francisco, CA"
  optional :unit, Anthropic::EnumOf[:celsius, :fahrenheit], doc: "Temperature unit"
end
```

This class describes data with a mandatory `location` and an optional `unit` limited to two values. Whether you are describing tool input or a structured output, `Anthropic::BaseModel` is the class to subclass.